**Can what I type into a Claude Managed Agents session actually change whether a tool call is allowed under `auto`? And would the same text relayed to a subagent work?**

Yes to the first, no to the second. Under the `auto` permission policy in the Managed Agents beta, the server can read your `user.message` events as your intent and allow a call that it would otherwise deny. A relayed instruction has no such effect, because nothing in a subagent's thread counts as your intent. Your client posts no messages in that thread, and the messages that the primary thread's agent sends to the subagent don't count.